**My compose file passes the same `.env` to every service, and the browser image ships with a profile that's already logged in. OK for a Claude browser agent?**

Change both. With the browser toolset (beta, Claude Python and TypeScript SDKs), the browser's environment should hold no credentials, and the browser should start from a fresh profile. That profile must not be signed in to any account whose data or actions you wouldn't hand to Claude.

The `javascript_exec` member, which runs script in the page and is off by default, shows why the login matters. It executes with the page's own authority, which means the page's cookies, its storage, and its signed-in sessions. A script in a logged-in tab acts as that account.